**Q: What goes in `sandbox.network.allowedDomains` in the Claude Code HIPAA sample? Our Git server is internal, if that matters.**

It matters. In the HIPAA settings example from the anthropics/claude-code repository, `sandbox.network.allowedDomains` lists the hosts that sandboxed commands can reach, and it ships with placeholder hosts. Replace them with your Git host and your package registry.

Because your Git host is internal, it needs a second entry. Add it to `NO_PROXY` and `no_proxy`, beside `localhost` and `127.0.0.1`. Without that, the sandbox forwards requests for the host to your corporate proxy, which often can't reach an internal host. An internal package registry needs the same treatment.